Scheduled tasks are not objects that the Compliance API exposes. None of its endpoints will list them, retrieve one, or delete one. What a Claude Enterprise organization can reach is the product of a task: the remote session list, a read-only listing of sessions that run in the cloud, returns the cloud runs of Cowork scheduled tasks. That coverage does not stretch to most runs of Claude Code cloud scheduled tasks.